An event planner named Sofia is organizing a conference. Every time she starts a new conversation in Claude Cowork, she points Claude to the same folder of vendor quotes and the same link to the agenda.

She can attach those materials once as the context of a project. In Cowork, a project is a workspace tied to a specific stream of work, and its context is one or more folders or links that Claude should work from. Every conversation in the project has access to them. Sofia clicks **Projects** in the sidebar, then **New project**, and sets up the vendor folder and the agenda link as the context. A conversation about catering on Monday and another about speaker timing on Thursday both have the same materials available, provided that she holds those conversations inside the project.